A developer prototyping a literature-review agent worries about loops that never end, hung commands and huge tool outputs once parallel helpers are involved. He wants concrete starting numbers.

Anthropic's orchestration mode example for the Claude API supplies a set. It is a single Python file in which a main agent fans work out to subagents, and its constants bound the run:

```python
MODEL = "claude-opus-5-6"
EFFORT = "xhigh"
REQUEST_TIMEOUT_SECONDS = 600
BASH_TIMEOUT_SECONDS = 60
TOOL_RESULT_MAX_CHARS = 8000
MAX_SUBAGENT_TURNS = 1 if DOC_TEST_MODE else 15
MAX_MAIN_TURNS = 1 if DOC_TEST_MODE else 30
```

In a normal run, with the `DOC_TEST_MODE` testing variable unset, the main loop gets 30 turns and the subagent loop gets 15. Requests time out at 600 seconds, bash at 60 seconds, and tool results are limited to 8000 characters. The pattern needs support for mid-conversation system messages on the chosen model and platform.